**Q: My Admin API request to register a Google Cloud bucket for customer-owned storage was rejected. How can I tell whether my organization is even allowed to do this?**

Read `error.details.error_code` in the response. When you register an External Storage (Anthropic's record of your bucket) for Enterprise Frontier Safeguards, which is in beta, three codes concern your organization's access:

- `provider_not_allowed`: customer-owned storage on Google Cloud Storage is unavailable for your organization. Contact your Anthropic account team.
- `grant_required`: Anthropic hasn't approved your organization for customer-owned storage. The Admin API troubleshooting guidance lists what to check before contacting your account team.
- `organization_not_eligible`: Anthropic doesn't offer customer-owned storage to your organization. The error's `message` either gives the reason or asks you to contact your account team.